**What controls where `ant beta:worker` connects? Self-hosted Claude Managed Agents. And what if it already went to the wrong place?**

The `ANTHROPIC_BASE_URL` environment variable is what you set. Worker commands pay no attention to `--profile`, so naming the `cma-server` profile from your terminal login does nothing for them. They reach your server once the variable holds the URL that you gave to `cma-server-admin login`:

```bash
export ANTHROPIC_BASE_URL=https://cma.example.com
```

Run the export before starting a worker, and repeat it in any new terminal. With the variable unset, a worker can contact `api.anthropic.com` and send its environment key there. If that has happened, replace the environment key. Setting the variable afterward corrects the destination of later requests, but the key that was sent still needs replacing.